The project structure in the sample REST API prompt of Anthropic's guide "Scaling agentic coding across your organization" tells Claude Code to "Organize code with clean architecture". Eight folders sit under `/src`, and three more sit beside it for tests, API documentation and database schema migrations. The `/tests` folder mirrors the src structure.

```
/src
  /controllers    - Request handling logic
  /services       - Business logic layer
  /models         - Data access layer
  /middleware     - Custom middleware (auth, validation, etc.)
  /routes         - API route definitions
  /utils          - Helper functions
  /config         - Configuration files
  /validators     - Input validation schemas
/tests          - Test files mirroring src structure
/docs           - API documentation
/migrations     - Database schema migrations
```